A pub's quiz host runs a Python script that prints trivia questions from Claude as they are generated. It silences every failure, so the host can't tell an overloaded service from a real bug.

The fix with the Anthropic Python SDK (latest version) is to wrap the whole stream, including the loop over `stream.text_stream`, in `try`. An error sent after the stream starts arrives as `anthropic.APIStatusError` with a status of 200 or none, so the handler tests `e.type`. It deals with `overloaded_error` and lets a bare `raise` pass every other type along.

```python
client = anthropic.Anthropic()

try:
    with client.messages.stream(
        model="claude-opus-5-6",
        max_tokens=1024,
        messages=[{"role": "user", "content": "Write ten geography trivia questions"}],
    ) as stream:
        for text in stream.text_stream:
            print(text, end="", flush=True)
except anthropic.APIStatusError as e:
    if e.type == "overloaded_error":
        print("\nOverloaded:", e.api_message)
    else:
        raise
```

The SDK doesn't retry after such an event.